**Two IDs and one irreversible call**

A `wrkspc_` workspace ID and an `ekey_` external key ID are what it takes to put a Claude Platform workspace under a customer-managed encryption key (CMEK). Check both before proceeding: there is no way to undo the attachment, and deleting the key leaves Anthropic unable to recover the data that it protects. The Admin API call in the Python SDK is `client.organization.workspaces.update`, and `external_key_id` in the response shows which key is attached.

```python
client = anthropic.Anthropic()

workspace = client.organization.workspaces.update(
    "<workspace-id>", external_key_id="ekey_<id>"
)
print(f"external_key_id: {workspace.external_key_id}")
```